An intern at an agricultural-advice company turned Anthropic's general pages on Enterprise Frontier Safeguards (EFS) into an internal runbook. EFS keeps retained prompts and responses in customer-controlled storage. The company, however, serves Claude to farm cooperatives through Amazon Bedrock, and several runbook steps don't match its setup.

The general EFS pages describe Claude Platform. They remain useful for Bedrock when read with these substitutions:

- A workspace with EFS on becomes the end customer's Bedrock project.
- A workspace without EFS becomes sending requests without a project.
- Storage is set up through AWS.
- Safety Cases, raised when automated review finds possible misuse, come only as files.
- Alerts for new Safety Cases use S3 event notifications.

The runbook's workspace, storage, Case delivery and alert steps are the ones to rewrite.